Sofia, an operations lead in Madrid, asked for a Friday summary on behalf of a team that also has members in Chicago. She is not sure which Friday hour was actually scheduled, and her plan is to wait and see when the first post lands.

There is a quicker check. In Claude Tag, scheduled work in a channel is called a routine, and Claude lists a channel's routines when asked. Sofia can write, "@Claude, list this channel's routines." The reply shows each routine with the day and time that Claude scheduled for it. By reading those times, she confirms that the time zone is the one she meant. The same list also tells a newcomer what scheduled work the channel already has, such as the weekly status digest.